An action that can't be undone should pass through a check that your application controls. That matters especially once Claude Fable 5.2 has been prompted to ask less and persist more, so keep such a confirmation step for anything risky or irreversible. The prompt in question is Anthropic's "Finishing work" system prompt text, which discourages stopping while work is owed. Treat its wording as a first draft and tailor it to what your agent does.